The tokenizer introduced with Claude Opus 4.7 is shared by six Claude Fable and Claude Mythos models: Claude Fable 5.2, Claude Mythos 5.2, Claude Fable 5.1, Claude Mythos 5.1, Claude Fable 5, and Claude Mythos 5. A tokenizer determines how many tokens a piece of input becomes. Because these six use the same one, any given prompt produces an identical token count on each of them.